**Planning for a long outage here. If our security endpoint stays down, does Anthropic keep hitting it on every Claude Enterprise request?**

No. Inference hooks, the Claude Enterprise feature that calls your AI security server for allow or deny verdicts, include a circuit breaker. Sustained webhook failures (timeouts, non-200 statuses, unparseable or oversized bodies, an unreachable endpoint) that are attributable to your server trip it, and enforcement stops.

From that point Anthropic stops contacting your server for governed requests, and your organization's failure handling setting applies to every request. That setting either blocks requests or lets them proceed without inspection, so check which one your organization has chosen before an outage happens.